**Q: My understanding is that when the Allium plugin picks a new data source for a query, data-matching is a required step and not an optional helper. Have I got that right?**

A: Yes. The description of `data-matching` in the Allium plugin for Claude says it is "Required when selecting a new data source for a query or analysis." The component matches an analytical question to the right Allium resource, which can be a table, a metric, a dashboard or a realtime endpoint. The requirement carries a condition: it is stated for the case where a new data source is being selected for a query or an analysis.